How many requests did it take to produce 120 graded answers? The developer of a hardware-store help bot built on Claude could not say. His results file held 120 tidy rows, his helper function retried rate-limited calls silently, and the bill was the only hint that more had happened.

An eval runner for a Claude API app should record the retry count with each attempt. The aim is that attempts run versus attempts scored can be read from the results data, and not just inferred from spending. For the help bot, a row that needed several tries after 429 or overloaded errors says so, and each line in the `errors.jsonl` sidecar for failed attempts carries its retry count too. This record accompanies the retry policy itself, which is backoff with jitter and a cap on attempts.